**How to supervise a Claude Fable 5 job in Claude Cowork**

These steps draw on Anthropic's July 2026 guidance for running Claude Fable 5 in Claude Cowork, the company's agentic AI system for knowledge work.

1. **Pick a job you can check.** Anthropic suggests starting with something like the first draft of next quarter's plan for your team. Knowing the priorities well lets you tell quickly whether the draft holds up.
2. **Supply a benchmark.** According to Anthropic, Claude Fable 5 turns to the context you shared when it reaches a decision point, and it uses the same context to check itself as it goes. Give it something concrete. An early draft paired with the final version of a report lets Claude work out your standards from the differences.
3. **Watch the side panel.** Beside the conversation, a panel lists what Claude intends to do, followed by the files it is reading and writing and the tools and skills it is using.
4. **Redirect early.** An error that would otherwise surface in the finished output appears as one wrong step in the plan. A single sentence corrects it, and Claude adjusts without starting over.
5. **Read the results.** Open the files that Claude produced and review them as you would a colleague's.
6. **Trace anything doubtful.** The record of the run remains in the conversation. Scroll back through the steps, files and tools, expand Claude's thinking to see its reasoning, or ask "Where did this figure come from?" and Claude points you to its origin.
7. **Raise the difficulty.** As results prove reliable, delegate larger jobs. Anthropic encourages harder work than people usually give AI, including unclear work or jobs lasting hours or days: name an outcome you own, explain how you would judge it, and let Claude propose the steps.